An IT team is building a cleanup utility that reads records and removes old projects through the Compliance API on Claude Platform. Some calls succeed with the team's key while others return 403, and the developer has been rerunning the failed ones by hand.

A 403 Forbidden is not something to retry unchanged. The general fix concerns the key: create one that carries the scope the call is missing, or switch to the right type of key, and then send the request again. A scope is a named permission on a key, such as `read:org_audit`.

Deletes deserve a second look. When the 403 comes from deleting a project or a file, the cause can also be that organization settings refused the delete. The utility should therefore report delete 403s without assuming that a new key is the answer.